**Q: I've been searching for a "Claude 3 system card" and a "Claude 2 system card" for a history piece. Am I using the wrong name?**

You are. The detailed documents for those two generations carry the title "Model Card" instead of "System Card". The Claude 3 Model Card is at https://www.anthropic.com/claude-3-model-card; it covers the Claude 3 models and includes the 3.5 addendum. The Claude 2 Model Card, covering the Claude 2 models, is at https://www.anthropic.com/claude-2-model-card. Both URLs end in `-model-card`, matching the titles. These two are the only entries on the Claude Platform Model cards page named that way, and every other entry is titled "System Card".